**Turning off schema transformation for Claude's structured outputs**

By default, a raw JSON schema used for structured outputs in the Anthropic TypeScript SDK is transformed for compatibility with Claude. You can switch that step off. The setting is `transform`, an optional boolean in the options of `jsonSchemaOutputFormat(schema, options?)`, the helper that creates a JSON schema output format from a raw schema. Leaving it out is the same as `transform: true`.

```ts
const message = await client.messages.parse({
  model: 'claude-sonnet-5-6',
  max_tokens: 1024,
  messages: [{ role: 'user', content: 'What are the first 3 prime numbers?' }],
  output_config: { format: jsonSchemaOutputFormat(schema, { transform: false }) },
});
```